**Q: Where's the cookie opt-out for claude.ai? I've clicked around for ages and can't find it.**

On claude.ai, open the overflow menu and click "Settings > Help > Your privacy choices". That is one of three ways Anthropic lets you control how and when your personal data is shared or used through cookies:

1. On anthropic.com, click "Terms and policies > Privacy choices" in the footer.
2. On claude.ai, click "Settings > Help > Your privacy choices" in the overflow menu.
3. Enable global privacy controls in your browser.

One limit applies whichever route you take. Necessary cookies, the ones that provide basic functionality such as authentication, site preferences and security, cannot be refused.